Two coworkers at a nonprofit compare screens. Both mentioned Claude in Slack and both were told the workspace wasn't ready, but the grant writer's message has no link to click, while the one sent to the IT coordinator does. The grant writer suspects something is broken for her account in particular.

Nothing is. Claude Tag adjusts its "This workspace isn't set up for Claude Tag yet" reply to the person who sent the message. The IT coordinator, a Slack workspace admin, sees that an admin can run `@Claude connect` or follow a settings link. Anyone who isn't a Slack workspace admin is instead told to ask one to run `@Claude connect`, and the settings link is left out. Both versions have the same cause: the workspace hasn't been paired with a Claude organization on a Team or Enterprise plan. The grant writer's move is to pass the request to the coordinator.